A company that already builds with Claude through Amazon Bedrock, Microsoft Foundry, Google Cloud Vertex AI or the Claude API can run a shopping agent or a merchant agent in that same environment. Anthropic names each of those four as a deployment target for the code that it ships in its commerce agent blueprint.